**Q: If modernize-assess in the code-modernization plugin finds a hardcoded password, it only masks it in the security part of the assessment, right?**

That is too narrow. The command tells Claude that discovered credential values never appear anywhere in `ASSESSMENT.md`, because the assessment gets shared and committed. Masking applies to every part of the file, whichever agent produced the finding. Technical Debt is the case it names, since that list quotes hardcoded config too and could carry a secret. Security Findings gives no credential values either and instead points elsewhere with this line: "Credential inventory in SECRETS.local.md (gitignored; not for sharing)". `SECRETS.local.md` is the separate file where the per-credential inventory is written.